Claude models, including Claude Opus 5.6 and Claude Sonnet 5.6, write responses that Anthropic describes as engaging. This makes Claude a good match for applications whose value lies in rich, human-like interaction, such as a language-practice partner or an interactive storytelling app built on the Claude API. Developers who prefer shorter replies in such an application can use prompt engineering, meaning they shape the prompt to guide the model toward the length they want.